A 400 error on every account was the outcome for one kind of request to Claude Fable 5.2 and Claude Mythos 5.2 from their launch on November 9, 2026. Two conditions produced it together: the request failed the prefix check, and it left `prefix_mismatch_behavior` unset. This was one of four changes from Claude Fable 5.1 that could break existing code. An application that edits its `system` value, alters `tools`, or rewrites earlier messages is the kind that developers needed to identify before switching models.